While setting up a recipe-suggestion app, a developer opens the key creation form in the Claude Console and looks for a dropdown labeled something like "type." He wants a credential that belongs to the app's backend, and he can't see where to say so.

The type of a Developer API key, the secret sent with each request to call Claude, is determined by the **Linked account** setting chosen at creation. There are three outcomes:

* Choosing yourself makes a personal key.
* Choosing a service account makes a service account key.
* Choosing **Not linked** makes a legacy workspace key.

For a shared, unattended backend like the recipe app's, the setting should point to a service account, and an organization admin has to create that kind of key. **Not linked** may look like the neutral option, but workspace keys are legacy, and new integrations should use one of the other two types.